**New to this: if I unpause my agent on self-hosted Claude Managed Agents but send nothing, will it sit quietly until I'm ready?**

Mostly, with two exceptions. After the unpause, each of the agent's own sessions waits for a message or for the answer to an open call.

The first exception is workflow runs. If one of a session's runs ends, such as at its time limit, the agent can start a turn with no message. The second is coordinators, meaning agents that list yours as a subagent. A coordinator's session can run your agent's work at once.

Separately from existing sessions, the agent's scheduled deployments start sessions again after the unpause, unless you pause or archive them first.